Five questions came back from the code review of a stargazing app's CI access plan: who vouches for the run, which account it acts as, in which workspace, with what scope, and for how long. The developer wants one definition answering them all.

A Workload Identity Federation (WIF) federation rule does. It governs how a GitHub Actions identity token is exchanged for an Anthropic access token to the Claude API. The example rule is named `gha-main`:

```json
{
  "name": "gha-main",
  "issuer_id": "fdis_...",
  "match": {
    "subject_prefix": "repo:your-org/your-repo:ref:refs/heads/main",
    "audience": "https://api.anthropic.com",
    "claims": {
      "repository_owner": "your-org"
    }
  },
  "target": {
    "type": "service_account",
    "service_account_id": "svac_..."
  },
  "workspace_id": "wrkspc_...",
  "oauth_scope": "workspace:developer",
  "token_lifetime_seconds": 600
}
```

Taking the questions in order: `issuer_id` references the registered issuer (`fdis_...`), `target` names the service account (`svac_...`), `workspace_id` gives the workspace (`wrkspc_...`), `oauth_scope` is `workspace:developer`, and `token_lifetime_seconds` is 600.